A reasoning summary that appears only once Claude has finished reasoning, on one model, and streams during the reasoning on another, is expected behavior in the Claude Messages API. Which of the two happens depends on the model. In both cases the summary is carried by `thinking_delta` events, and the thinking display setting that produces it is `"summarized"`.